Eighty percent positive feedback is the figure that Anthropic's customer case study gives for sellers who used AI-generated vehicle listing descriptions. Those descriptions were written with Claude, and the 80% result is one of two headline numbers in the case study, alongside a 2x increase in consumer lead responses and test drives. The company that achieved it is Cox Automotive, the automotive services and technology provider.